Kenji runs revenue operations and is setting up a new Slack channel for the enterprise sales pod. He wants reps to ask Claude about renewals and stuck prospects there, and he needs to know what has to be in place before announcing it.

Pulling deal and account state with Claude Tag has one required connection, in the Go-to-market category. Salesforce, HubSpot and Gong are examples. This connection is what pulls the account records (customers) and the deal records (sales prospects), so prompts about renewals, stalled deals, pre-call briefs and pipeline digests all depend on the channel having it. Kenji can confirm the setup by posting in the new channel:

```text
@Claude what can you access from this channel?
```

If no Go-to-market connection is present, an admin can add it to the channel.